A developer looking for the status of an end customer on zero data retention (ZDR) finds it under an Enterprise Frontier Safeguards (EFS) name. Although ZDR traffic runs in a workspace of its own under separate terms, the platform marks the customer with the very mark that EFS uses, so the status is reported in the same place. C# and Go code reads `Programs.Efs.Status`, and the field is otherwise named `programs.efs.status`.